Iterative refinement is how the Common Room plugin's Prospector usage guide describes working through a search for companies or accounts. Claude is told to start with the user's initial criteria. When the user follows up with refinements, Claude is to accept them as adjustments to the filters and not as a fresh search. The plugin is a partner-built one in the GitHub repository anthropics/knowledge-work-plugins.